**Claude Code sandbox changes in 2.1.328**

The Claude Code sandbox changed in two ways in version 2.1.328. First, a shell command that a PermissionRequest hook rewrites to a sandbox-excluded command runs outside the sandbox. Second, a sandbox that can't start is reported differently unless `sandbox.failIfUnavailable` is set: the next sandboxed Bash command is refused, and it says that the sandbox is off for the session.